`strictPluginOnlyCustomization`, when an organization's managed settings set it to `true` or to a list including `mcp`, blocks you from adding MCP servers in Claude Code with `claude mcp add` or `claude mcp add-json`. To get the server anyway, install a plugin that provides it. You can also ask your administrator to distribute it in a plugin or, for a remote HTTP or SSE server only, to provide it through the `managedMcpServers` managed setting.